**Who is the Prior Auth Review sample skill for?**

*I do clinical review at a health plan and I'm no programmer. Is Claude's Prior Auth Review skill aimed at someone like me, or is it really for developers?*

You are the intended user. The Prior Auth Review sample skill is designed for payer clinical reviewers who need to significantly cut the time it takes to reach an initial recommendation, without writing code from scratch. It digests a prior authorization request packet, performs initial checks for a human reviewer to verify, summarizes the argument for medical necessity, and confirms that the required documentation is there. Because it's a sample, expect to read its README.md file and adjust the skill to your own use cases.